plugin-commands.md is an example file in the plugin-dev command-development skill and contains 10 plugin-specific examples of Claude Code slash commands. It covers simple plugin commands with scripts, multi-script workflows, template-based generation and configuration-driven deployment. It also includes agent and skill integration, multi-component workflows, validated input commands and environment-aware commands.